# Lab exercise: tracing the branches of a Docker Compose MCP tunnel token switch

In Claude Enterprise, a Docker Compose install of an MCP tunnel moves to a new connect token (the credential its tunnel client reads at startup) by briefly running two clients. After the new token is stored in `data/connect-token`, these commands run in one shell from the deployment directory:

```bash
OLD=$(docker compose ps -aq tunnel-client)
docker compose up -d --no-deps --no-recreate --scale tunnel-client=2 tunnel-client
NEW=$(docker compose ps -aq tunnel-client | grep -v "$OLD")

sleep 5; docker logs "${NEW:?}" 2>&1 | grep "at capacity" ||
  { docker logs "$NEW" 2>&1 | grep "relay authenticated" && docker stop "$OLD" && docker rm "$OLD"; }
```

**Task A.** Name the next move for each result of the last command.

- `relay authenticated`: continue.
- No output: run the command once more.
- No output again, or `at capacity` on any run: begin recovery by taking out the second client.

**Task B.** Write the removal commands and say where they run. `docker logs "$NEW"` comes first and shows why the client failed. `docker rm -f "$NEW"` then removes the container. Both expand the variable assigned above, so they belong in the shell that ran the switch.

**Task C.** Explain `at capacity`. The `--scale tunnel-client=2` option adds a client, which needs the tunnel to be below its tunnel client limit. To correct this cause, follow "The tunnel is at capacity".

**Task D.** Pick the re-entry point once the cause is corrected. It is **Store the new token**, one step before the commands shown here. Recovery may have put the old token back in the file while the fix was pending, and that step stores the new token again before another second client starts.